A backend engineer at a small investment firm wants to study forty companies at once and keep what each study turns up. One agent working alone on one job doesn't match that goal. Anthropic's Research Desk workshop, titled "Workshop: staff a research desk with agents", builds the shape she is after. It lives in `research-desk/` of the GitHub repository anthropics/cwc-workshops and is billed as the financial edition of the Claude Managed Agents workshop for the AI.Engineer World's Fair. In the coding workshop, one agent got a standing job on a repository. Here the participant builds a "desk": many agents working in parallel, pooling what they learn into shared memory, and coordinated by an agent the user simply talks to. All of it sits behind a web console, and the console's server does the orchestrating.